**One federation rule, several workspaces: what does the token cover?**

Q: Our federation rule is enabled in three workspaces, so I figured the token it gives us would work across all three. Is that how it goes?

A: No, each token covers just one. In the Claude API, a federation rule binds an external OIDC identity to Anthropic and mints an OAuth access token, and that token is scoped to a single workspace where the rule is enabled. When a rule is enabled for more than one workspace, as yours is, the caller picks the workspace at exchange time, meaning the moment the external identity is exchanged for the token. Your workload therefore chooses one of the three when it performs the exchange.